**Invoking `/example-command`**

`/example-command` is the slash command for the example-command skill in the Claude Code example-plugin, published by Anthropic in the GitHub repository `anthropics/claude-plugins-official`. A user types the command and follows it with arguments. The skill's "Example Usage" block shows one call with a single argument and another call with two arguments:

```
/example-command my-argument
/example-command arg1 arg2
```